# Evaluation memo: adopting the Claude advisor feature

**What it is.** The advisor lets a faster executor model consult a higher-intelligence advisor model for guidance during generation. We are considering it for a multistep research agent that would run on the Claude API or on Claude Platform on AWS.

**Maturity and data handling.** The feature is in beta on select models, and it is eligible for zero data retention. Covered Models are the exception. A model such as Claude Opus 5.6 needs 30-day retention, even in the advisor role, unless the organization qualifies to use it with zero data retention.

**Model coverage.** Both platforms support the Opus versions 4.6, 4.7, 4.8, 5, 5.5 and 5.6, the Sonnet versions 4.6, 5, 5.5 and 5.6, the Haiku versions 4.5 and 5.5, and the Fable versions 5, 5.1 and 5.2. Within either platform, the Messages API and Claude Managed Agents list exactly the same models, so model coverage doesn't decide between the two APIs.

**Setup.** With the Messages API, we would put a tool of type `advisor_20260301` in the request's `tools`, name the advisor model in it, and send the `advisor-tool-2026-03-01` beta header. With Managed Agents, we would set `advisor` to `{"type": "enabled", "model": ...}` in the agent's `multiagent` block.

**Controls.** The two APIs differ here. The Messages API tool accepts `max_uses`, `max_tokens` and caching options, and the Managed Agents setting accepts none of the three.

**Recommendation.** We want to set `max_uses` and `max_tokens` on the advisor during the trial, so the trial should use the Messages API.